**Fable and Mythos: bash tool supported? I've only seen examples using Opus.**

Both families work with it. The Claude API bash tool, through which Claude requests shell commands that your application runs in its own bash session, supports three Fable models: `claude-fable-5-2`, `claude-fable-5-1` and `claude-fable-5`. It supports four Mythos models as well: `claude-mythos-5-2`, `claude-mythos-5-1`, `claude-mythos-5` and `claude-mythos-preview`.

The tool definition stays the same as in an Opus example, and only the model ID changes. In the Python SDK:

```python
client = anthropic.Anthropic()

response = client.messages.create(
    model="claude-fable-5-2",
    max_tokens=1024,
    tools=[{"type": "bash_20250124", "name": "bash"}],
    messages=[{"role": "user", "content": "Show disk usage for this folder."}],
)
```